Staying coherent over a long task, following instructions well, and writing better code are gains that a lengthy back-and-forth coding session can see, and they are paid for in tokens. Both the gains and the higher usage come from the same behavior: Claude Opus 4.8 reasons more after user turns when it works as an interactive coding agent with multiple user turns.